`claude auto-mode config` is the Claude Code command for confirming that the auto mode rules include the entries you wrote. Run it after saving changes to `autoMode.environment`, the setting that tells the auto mode classifier which repos, buckets, and domains are trusted, and look for your additions among the rules.

```
claude auto-mode config
```